**Does letting the server check tool calls cost extra?**

*I've been avoiding the automatic permission option in Claude Managed Agents because I assumed each safety check adds to my bill. Am I right? And which policy should I normally pick?*

That assumption is wrong for Anthropic-hosted Claude Managed Agents (beta): there, the checks performed by the `auto` permission policy aren't billed. `auto` is also the recommended policy for most tools. With it, the server determines for each tool call whether to allow it, deny it, or ask you. The alternatives are `always_ask`, where each call waits for your approval, and `always_allow`, where calls run without a check. Start from `auto`, but choose `always_ask` where a person has to approve every call, since `auto` can run a call without approval.